Waiting to see the first new-format entry before updating your tooling is too late for the beta Access Transparency transparency log. Plan on the switch being possible at any point once a verifier release that can rebuild the format is out. A team running in-house verification code must add the format's fields and the rule for which entries to rebuild ahead of the switch. A team running Anthropic's open-source tool installs the `axt-verify` release supporting the new leaf version as soon as it is published.